Supported models for Claude Managed Agents (beta) split into six 4.x IDs and fourteen others.

The 4.x models: `claude-opus-4-8`, `claude-opus-4-7`, `claude-opus-4-6`, `claude-opus-4-5-20251101`, `claude-sonnet-4-6`, `claude-haiku-4-5-20251001`.

The rest: `claude-opus-5-6`, `claude-opus-5-5`, `claude-opus-5`, `claude-sonnet-5-6`, `claude-sonnet-5-5`, `claude-sonnet-5`, `claude-haiku-5-5`, `claude-fable-5-2`, `claude-fable-5-1`, `claude-fable-5`, `claude-mythos-5-2`, `claude-mythos-5-1`, `claude-mythos-5`, `claude-mythos-preview`.

An agent names its model in the required `model` field.